`SELF_HOSTED_AGENT_PROXY_LISTEN_ADDR` sets the address of the listener in Claude Code's self-hosted Agent Proxy, and its default is `:8080`. `SELF_HOSTED_AGENT_PROXY_HEALTH_ADDR` does the same for the health listener, with a default of `:8081`. Each environment variable accepts either `host:port` or just `:port`. The two can't share a port: the health listener has to be on another port than the listener.

```bash
export SELF_HOSTED_AGENT_PROXY_LISTEN_ADDR=:8080
export SELF_HOSTED_AGENT_PROXY_HEALTH_ADDR=:8081
```